**Deciding whether AI Fluency for Scientists fits you**

AI Fluency for Scientists is a Claude Academy course, currently in beta, that teaches a structured, AI-fluent way to approach scientific work. Four questions help settle whether to take it.

*Is it aimed at your field?* The intended learners are working scientists in the life sciences. Bench researchers, computational researchers and clinical researchers are all included, and prior experience with AI is not required.

*Can you fit it in?* The course has 40 lessons and runs about 3 hours in total. A single lesson lasts between 2 and 7 minutes. Expect to work rather than only read, since most lessons are hands-on exercises carried out in Claude.

*Do you need a credential?* The course awards no completion badge. If a badge is what you are after, it will not supply one.

*Do the outcomes match what you lack?* By the end you should be able to do three things:

- obtain help analyzing sensitive data while keeping the data itself unshared
- request answers that you can verify, because the code, the assumptions and the sources are shown
- hand off an entire workflow and test whether its result deserves trust

You also leave with three things that you built yourself. The first is a workspace in which Claude already knows your research, so you no longer have to explain it. The second is an agent that looks for new papers in your field and sends you a report each week. The third is a benchmark of five tasks that reveals whether a newly released model handles your work better.